**Claude Code GitHub Actions and the default inference route**

Claude Code GitHub Actions sends its model calls to the Claude API unless it is configured otherwise. Two changes move inference to your own cloud account. First, set the provider input on the `anthropics/claude-code-action` step in the workflow file. Second, configure your cloud to trust the workflow's OpenID Connect (OIDC) token, which GitHub issues to the workflow. The supported destinations are Amazon Bedrock, Google Cloud's Agent Platform, and Microsoft Foundry. For Bedrock, the provider input looks like this:

```yaml
with:
  use_bedrock: "true"
```